**Why a plant connector is kept narrow**

Fewer breakages when a vendor ships an update, simpler security and behaviour that is easier to follow are the benefits that Anthropic's Claude for Manufacturing plugin attributes to a connector with limited reach. Acting on that view, it restricts what Claude builds for an ERP, MES or similar system to the entities already named during scoping in Step 2. The restriction appears as Step 7 in the workflow of the plugin's `custom-connector` skill.